**Claude Code's temporary scratchpad folder**

The scratchpad is a temporary folder that Claude uses in Claude Code, and it can be cleared. Because of that, Claude Code 2.1.325 (November 13, 2026) changed the instructions given to Claude so that files you will want are kept somewhere other than the scratchpad folder.